**Session event list as the record of workflow runs (Claude Managed Agents, beta)**

In Claude Managed Agents, the session's event list is where a client looks up dynamic workflow runs, the runs an agent starts for work with many pieces. No endpoint lists runs directly. After a reconnect, list the session's events with the `types[]` filter set to `workflow_run.created` and `workflow_run.status_ended`. A run is open when its `workflow_run_id` appears on a `workflow_run.created` event and on no `workflow_run.status_ended` event.